Dr. Okafor runs a materials research group and has a project that will take an AI agent several days of largely independent work. He needs to know which model is meant for that and what to put in the budget.

On the Claude Platform, the match is Claude Fable 5.1, which Anthropic describes as "Next generation intelligence for long-running agents." Anthropic lists it for multi-day autonomous projects and expert-level work for frontier research. Prices are per million tokens (MTok): $10 / MTok for input and $50 / MTok for output. Prompt caching, which supplies Claude with background knowledge and examples at lower cost for long prompts, is $0.25 / MTok to read and $12.50 / MTok to write, for a 5-minute TTL (time to live). A run with 2 MTok of uncached input and 1 MTok of output would cost $70.